**Where the size check goes in a chat turn**

Tomás is writing a recipe-planning chatbot in Python and wants to shrink long conversations. He isn't sure whether to measure the conversation before or after Claude replies.

In the manual context compaction pattern from the Claude Cookbook (November 2025), the check comes last. Compaction swaps the history for a summary once tokens pass a threshold. Each turn first appends the user's message, calls the API, and appends the reply:

```python
messages.append({"role": "user", "content": user_input})
response = client.messages.create(
    model=MODEL,
    max_tokens=2048,
    messages=messages,
)
messages.append({"role": "assistant", "content": response.content})
```

Here `client` is an Anthropic Python SDK client, `MODEL` holds the model name, and `messages` starts as an empty list. Only after the assistant turn is stored does Tomás read `response.usage` and decide whether to compact, so the latest exchange is part of what gets summarized. The pattern is meant for user-driven chats without tools.